# Subagent, advisor and workflow threads compared

Three kinds of child thread can turn up in a Claude Managed Agents (beta) session: threads of subagents that the primary thread's agent delegates to, threads for advisor consultations, and threads of a workflow run, in which the server executes a program that the primary thread's agent wrote. All three report their lifecycle on the primary thread, the stream at `/v1/sessions/{session_id}/events/stream`.

| | Subagent | Advisor consultation | Workflow run thread |
| --- | --- | --- | --- |
| How to recognize it on `session.thread_created` | `session_thread_id` plus its `agent_name` | `agent_name` is `anthropic.advisor` | Also carries `workflow_run_id` |
| Counts toward the 25-child-thread limit | Yes, even when idle, until archived | No | No |
| What it returns, on the primary stream | A report as `agent.thread_message_received` | Advice, with `from_agent_name` set to `anthropic.advisor` | No event records the result |

**Advisors need no separate event handler.** Their events have the same types as any other thread's, and the reserved name is what sets them apart.

**Run threads are partly visible from the primary stream.** It carries their creation, running, idle and terminated events, the `workflow_run.*` events of the run, and any tool calls that need your client, cross-posted as they are for every child thread. The prompt given to a run thread is absent, since it remains on that thread's own stream. Completion is signaled by the thread's `session.thread_status_terminated` event, but what the thread handed back to the workflow cannot be read from events.

**Cleanup differs too.** You may archive a subagent's finished thread to release its place under the limit, though nothing obliges you to. Run threads are archived by the server, and a client cannot archive one while its run is open.